**`Type::AGENT_MESSAGE` and similar constants in Claude Ruby SDK v2**

`Anthropic::Beta::Sessions::BetaManagedAgentsAgentMessageEvent::Type::AGENT_MESSAGE` is one of the single-member enum constants removed in v2 of the Claude Ruby SDK (API version `2026-10-21`). Replace each removed constant with its symbol. On these beta Managed Agents classes `type:` now has a default, so you can leave it out when building a model instance, and also in `client.beta.sessions.resources.add`.

```ruby
event.type == :"agent.message"

Anthropic::Beta::Sessions::BetaManagedAgentsTextBlock.new(text: "Hello Claude!")
```